**Tool output isn't something a person typed, so I assumed it belongs in an assistant message when I call Claude on Amazon Bedrock. Right?**

It belongs in a user message. With Claude on Amazon Bedrock, tool results enter the conversation as a user message containing all the tool result parts, even though your server generated them. The assistant message before it is Claude's own request to use the tool.

The Claude Academy Amazon Bedrock course does this in one line of Python with its own helpers:

```python
add_user_message(messages, run_tools(parts))
```

`run_tools(parts)` executes the tools Claude requested and returns the formatted tool result parts, and `add_user_message()` places them together in a user message. After that, the conversation has the back-and-forth Claude needs to provide a final response.